Five outcomes of a successful Claude Messages API call deserve their own handlers. A request to run a tool goes to tool handling (`tool_use`). Output that hit the token limit goes to truncation handling (`max_tokens`), and output that filled the context window goes to context-limit handling (`model_context_window_exceeded`). A paused server-tool turn needs pause handling (`pause_turn`), and a declined request needs refusal handling (`refusal`). All five values come from `stop_reason`, which should be checked on every response. Requests that enable Resumable Messages (beta) follow that feature's own steps for these five values.